`claude_code.py` in the archived riv2025-long-horizon-coding-agent-demo holds an initial message and a continuation message for the coding agent, and commit `3744400` changed both. The initial message was updated to say "WAIT for CI/CD deployment" and "Do NOT proceed until status=succeeded". The continuation message was simplified: it has the agent check deploy-state, the deployment status kept in AWS SSM, and wire `VITE_API_URL` into the frontend if it is missing.